**Request budget: a status dashboard for Claude Managed Agents sessions**

A team runs code-maintenance work on Claude Managed Agents and wants a dashboard that shows 150 live sessions. The budget below checks the design against the per-organization limits, none of which draw on the Messages API rate limits.

*Reads.* Retrieve, list, and stream calls are examples of read endpoints, which are limited to 1,200 requests per minute for the organization. Retrieving each session every 10 seconds costs 150 × 6 = 900 requests per minute, leaving 300 for every other reader. A 5-second interval would need 1,800 and go over.

*Creates.* Endpoints that create resources such as agents, sessions, and environments have a lower limit of 300 requests per minute, also per organization. A morning kickoff that opens 450 sessions needs to be spread over more than one minute. Even pacing matters within the minute as well, because Claude API rate limits can be enforced over shorter intervals and short bursts can trigger errors.

*Files.* The dashboard also uploads inputs and downloads files through the Files API. That API has a single per-organization limit covering upload, list, retrieve, download, and delete operations, so a cleanup script deleting old files uses the same allowance as the uploads. The budget takes the current value from the Files API rate limits documentation.

| Traffic | Planned rate | Limit |
| --- | --- | --- |
| Managed Agents reads | 900 per minute | 1,200 per minute |
| Managed Agents creates | 150 per minute for three minutes | 300 per minute |
| Files API, all operations | One shared throttle | One shared limit |